**"This server's URL is missing or not a valid URL" in Claude Code**

This error means Claude Code refused to begin an OAuth sign-in for a remote MCP (Model Context Protocol) server, because the `url` configured for that server doesn't parse as a URL. Running `claude mcp login <name>` in your shell prints the refusal in this form, unless Claude Code has a more specific configuration problem to report for the server:

```text
Couldn't complete authentication for "<name>": This server's URL is missing or not a valid URL, so sign-in can't start. Fix the URL in its MCP config (or set the environment variable it uses) and try again.
```